`claude-mythos-5` identifies Claude Mythos 5, the model Anthropic launched on June 9, 2026 for Project Glasswing participants. Its companion release that day was Claude Fable 5 (`claude-fable-5`), then the most capable model open to all customers. The two shared three specifications: a 1M token context window by default, 128k max output tokens, and adaptive thinking that was always on. Claude Fable 5 also came with a retention condition. It required 30-day data retention and was not available under zero data retention.